An in-house user of Anthropic's ip-legal plugin (claude-for-legal repository) works from practice-level context alone, without per-client separation. For private-practice users, that separation is switched on during the cold-start interview, which is the step that produces the practice profile. It can also be switched on by editing the practice-level CLAUDE.md, under its `## Matter workspaces` heading. The feature, which is off by default, is called matter workspaces and is managed by the matter-workspace skill.